**Q: We're an Okta shop. What kind of app do I register so Claude Desktop users can sign in to our LLM gateway with their work accounts?**

Create a **Native** application in the Okta Admin Console and give it two grant types: **Authorization Code** and **Refresh Token**.

The redirect URI is the address where the browser returns after sign-in. Okta compares it exactly, port included, so choose one fixed port and register it. With port `53180` as an example:

```text
http://127.0.0.1:53180/callback
```

If you also register a second redirect URI for developers who sign in to the gateway from Claude Code in the terminal, it uses that same port. Keep a note of the number, because you enter it later as **Redirect port** in Claude Desktop's **Gateway SSO IdP (OIDC)** settings.